When a skill loses a blind comparison, four kinds of weakness are examined as possible causes:

- ambiguous instructions, leading to suboptimal choices
- missing tools or scripts, forcing workarounds
- gaps in the coverage of edge cases
- poor error handling, causing failures

The agent that checks the losing skill against these questions is the Post-hoc Analyzer, part of the skill-creator plugin in the anthropics/claude-plugins-official repository.